**Our gateway needs an auth header. Can I just add it under request headers in the Claude Desktop 3P admin console? It seems like the quickest route.**

Please don't. The Enterprise Admin Console stores each request header value that you save and delivers it to your users' Claude Desktop apps, so a header is the wrong place for a secret. Keep request headers for routing and tenant values only.

When model requests need a credential or a sensitive header, supply it from a helper script installed on every device. Enter that script's path in the **Helper script** field, with the **Helper script** credential kind. The console then holds the path and not the script itself.